Slide layouts and branding come from the user's own PowerPoint template when a PPT template skill is built with Anthropic's anthropics/financial-services repository, so the file should hold the layouts and branding the user wants. When no such file has been given, Claude's first instruction is to request the path to it, in either .pptx or .potx form. That request is step 1, titled "Ask for the template file", of the slash command `ppt-template` in the repository's financial-analysis plugin.